**Seeing what changed on an OAuth app**

Knowing that an OAuth app was modified is often less useful than knowing which field changed. The Claude Compliance API can supply that detail in `GET /v1/compliance/activities`: an entry names the changed field in `type` and gives two strings, `previous_value` and `current_value`. A consumer should allow for the list being absent, since it is optional. These entries sit in the `updates` array of the `platform_oauth_app_updated` activity.